A team building a continuous-integration helper for mobile games wants Claude to watch a long build scroll by and react the moment a warning appears. They search for a way to feed lines to the model while the command is still running.

The Claude bash tool offers no streaming of command output. Claude replies with `stop_reason: "tool_use"` and a `tool_use` block naming the command, and the application runs it. Claude sees the output only once the application sends a `tool_result` block in the following request to the Messages API.

For a build such as `npm install && npm run build`, the helper collects the output, truncates it if it is long, and returns it under the matching `tool_use_id`. Claude can then comment on the warnings. A deadline on each command stops a stuck build from blocking the session, and a timeout is reported with `is_error` set to `true`.